Advertisers on X (Twitter) who want Claude's help with planning campaigns, reviewing delivery, preparing creative, examining audiences, tracking conversions, attributing results or optimizing can find a set of 12 skills for those jobs on the Claude marketplace. All 12 are read-only, according to the listing. The plugin that contains them is called X Ads - Automations.app.